# Timeline of One Scheduled Sentry Triage Run

This sequence follows a single run of the agent in the Sentry triage quickstart, a Claude Managed Agents project in the anthropics/claude-quickstarts repository.

**9 AM Eastern, on a weekday.** The cron schedule `0 9 * * 1-5` fires a deployment, which starts a Managed Agents session. There is no host process waiting for this moment: Anthropic's platform holds both the schedule and the refreshable Sentry OAuth credential.

**Step 1: search.** The agent looks through the selected Sentry project for unresolved issues seen in the last 24 hours.

**Step 2: gather context.** For the highest-impact candidates, it pulls representative events, stack traces, and release and trace context.

**Step 3: classify and rank.** Each issue is labeled new, regression, escalating or ongoing, and the list is ordered by the number of users affected.

**Step 4: ask Seer.** Seer supplies root-cause analysis and remediation guidance, and the agent reaches it by calling the MCP tool `analyze_issue_with_seer` for the top issues. Where the organization has no Seer available, the agent stops retrying and carries on with model hypotheses that are clearly labeled as such.

**Step 5: write.** The run ends with a one-page report that states Seer's availability explicitly and gives evidence, root cause and remediation guidance.

**Throughout the run.** The agent handles everything it reads from Sentry, and everything Seer returns, as untrusted data. It does not resolve issues, modify code, run Autofix or open pull requests at any step.